After twenty minutes of back and forth in Claude Cowork, Hannah finally has a prep sheet that follows her own discovery questions and format. She dreads repeating those corrections before next week's calls. She can keep them as a skill. A plugin skill such as `/call-prep`, from the Sales plugin, is a starting point that she can customize with her own practices and expertise, or she can save what she has done as a skill of her own. In the same task, she sends:

```
Make what we've done in this task so far into a skill, or edit the /call-prep skill with my feedback.
```

It takes a few minutes of conversation, and from then on the skill runs with her standards.